An engineering vice president at a Korean electronics supplier is comparing two large local IT firms and wants to know what each says it will emphasize when selling Anthropic's AI.

LG CNS and Samsung SDS, both launch partners of the reseller program for the Claude Partner Network, made statements about their plans. LG CNS said: "We will continue to bring Claude to customers across industries and businesses, with a focus on agentic AI and agentic coding." Samsung SDS said: "By combining Claude with Samsung SDS's industry expertise, we will help grow AI adoption in Korea."

LG CNS thus named a technical focus, while Samsung SDS pointed to its industry knowledge. Both statements are the companies' own and describe intentions. The other two Korean launch partners were Megazone Cloud and SK AX.